**We're not on Enterprise. Can we still script Claude Tag Bundle credentials through the API? I assumed it was generally available.**

It isn't generally available, and it isn't open to every plan. The Claude Tag API is in beta, and only Claude Enterprise organizations can use it. That limit covers the operations that add, read, update and delete the credentials held by a Claude Tag Bundle, which Claude uses to call outside services from Slack.

For an Enterprise organization, the beta header that identifies the feature is:

```
experimental-claude-tag-2026-10-21
```

In the Python SDK, the credential methods sit under the beta namespace, at `client.beta.organization.claude_tag.bundles.credentials`.